**Questions and answers: MCP servers and hook events in plugin-dev**

*What is the mcp-integration skill for?*
It is a skill in plugin-dev, Anthropic's toolkit for Claude Code plugin development. Developers use it to bring external services, APIs, databases or tools into a plugin by way of Model Context Protocol (MCP) servers.

*Which server types does it cover?*
There are four. A stdio server is local, SSE is the hosted/OAuth type, HTTP is the REST type, and WebSocket is for real-time use. Example configurations are provided for stdio, SSE and HTTP.

*What does it say about configuration?*
The skill treats MCP server configuration in `.mcp.json` versus `plugin.json`. It also covers the expansion of environment variables, both `${CLAUDE_PLUGIN_ROOT}` and user variables.

*Does it address authentication and tool use?*
Yes. Its authentication patterns are OAuth, tokens and env vars. It explains how MCP tools are named and used in commands and agents, and it discusses integration patterns and performance optimization. The three reference docs are server-types, authentication and tool-usage.

*Which phrases trigger it?*
Examples are "add MCP server", "integrate MCP" and "configure .mcp.json".

*Where are hook events covered?*
Those belong to a different plugin-dev skill, hook-development, whose subject is event-driven automation. It covers nine events: SessionStart, SessionEnd, UserPromptSubmit, PreToolUse, PostToolUse, PreCompact, Notification, Stop and SubagentStop.